**A forgotten profile value on turn three**

An app opens a Claude API message thread (beta) with a user profile ID attached, and a bug drops it from the third request. That request gets a 404 with `thread_not_found`. The usual recovery, resending the whole conversation in a new create request, is the worse option here because a replay can cost earlier thinking blocks. Restoring the original value and sending the continue request again is the better fix. Swapping in another value, or introducing one mid-thread, triggers the same error, so send one `passthrough` user profile ID on all requests of the thread or on none.